A policy in one test case lapsed, was reinstated, and had a loss two weeks later. A graduate student studying agent errors asks whether such a recent policy event should raise the fraud score. She is working with desk_agent, the auto claims eval in the anthropics/claude-cookbooks repository.

Under step 9.9 of the eval's fictional Acme Insurance manual, the reinstatement adds nothing to the 30-day indicator, one of the fraud indicators scored from the section 5.1 table. Only two kinds of date count for it: the policy inception date, and entries in the change log marked "limits increased". Each is counted from the date printed. A reinstatement does not count. To grade the case, she looks at the inception date and any "limits increased" entries, measures calendar days from them, and ignores the reinstatement date for this indicator.